# Worked example: a one-key review prompt in the Claude Code VS Code extension

Priya uses VS Code on Windows with her window connected to WSL. She has the Claude Code extension and wants quick ways to start conversations.

She begins with the Command Palette, pressing `Ctrl+Shift+P` (on a Mac it is `Cmd+Shift+P`) and typing "Claude Code", which is how most of the extension's commands run by name. Three opening commands have no keyboard shortcut listed: **Open in New Window** starts a conversation in a separate window, **Open in Side Bar** shows Claude in the sidebar, and **Open in Terminal** uses terminal mode.

For the sidebar she makes her own shortcut. She binds a key to the command `claude-vscode.sidebar.open` and gives the binding these arguments:

```json
"args": { "prompt": "Review this file" }
```

Her key now prefills a new sidebar conversation with that text. Prefilling requires Claude Code v2.1.330 or later.

Two other commands already have shortcuts. **Open in New Tab** opens a new conversation as an editor tab, and **Focus Input** flips focus between the editor and Claude. Although her window is connected to WSL, the Windows keys apply: `Shift+Alt+Y` and `Alt+Y`, both needing extension version 2.1.335 or later. The same holds for SSH hosts and dev containers. A Mac user presses `Cmd+Shift+Esc` and `Cmd+Esc`, and a Linux user presses `Ctrl+Shift+Esc` and `Ctrl+Esc`.

Whenever a shortcut needs Claude focused, Priya presses `Alt+Y` from the editor first, which moves her to the prompt box.